**The `tool.call` event in Claude Code mods**

`tool.call` is the event that fires when Claude Code is about to run a tool. It covers the calls Claude makes directly, calls made by a subagent, and calls to MCP tools. A mod handles it by registering a hook, a JavaScript event handler, with `on('tool.call', handler)`. Because the hook sees each tool before it runs, it can refuse the call, change the call's arguments, or let the call through unchanged.

```javascript
on('tool.call', async ($, e, next) => {
  $.ui.log('Claude is about to use ' + e.tool)
  return next(e)
})
```